`agent_id` and `environment_id` are the output names chosen by the quickstart of the Anthropic Terraform provider (beta). Each reads the `id` of a resource, and together they are the IDs that a Claude Managed Agents session needs:

```hcl
output "agent_id" {
  value = anthropic_beta_agent.assistant.id
}

output "environment_id" {
  value = anthropic_beta_environment.sandbox.id
}
```

Here `assistant` and `sandbox` are the labels given to the agent and environment resource blocks in `main.tf`.